Every saved conversation in a drone photography booking tool turns out blank. The developer's logger writes the first event of each streamed reply to the database and ignores the rest.

In a streamed Claude Messages API response with web search, that first event is `message_start`, and it holds only the shell of the message. It has `"role":"assistant"`, the `model`, an empty `content` array, and `null` for both `stop_reason` and `stop_sequence`. Anthropic's weather example on `claude-opus-5-6` opens like this:

```sse
event: message_start
data: {"type":"message_start","message":{"id":"msg_01G...","type":"message","role":"assistant","model":"claude-opus-5-6","content":[],"stop_reason":null,"stop_sequence":null,"usage":{"input_tokens":2679,"cache_creation_input_tokens":0,"cache_read_input_tokens":0,"output_tokens":3}}}
```

The token counts are early figures too: 2679 input and 3 output here, against 10682 and 510 in the later `message_delta` event. The logger should gather the content block events that follow, or call `stream.get_final_message()` in the Python SDK to get the complete `Message`.